**Pipeline pattern for slash commands: what is it?**

A Claude Code slash command that processes output from previous commands. The term comes from the `advanced-workflows.md` reference of the command-development skill, in the plugin-dev plugin of Anthropic's `claude-plugins-official` repository, where it is listed among the command composition patterns. The example is an "Analyze test failures" command. Its input is test output, so its first step reads that output and carries a note that `/test-all` should be run first if it hasn't been already:

```markdown
---
description: Analyze test failures
---

# Analyze Test Failures

## Step 1: Get test results
(Run /test-all first if not done)

Reading test output...
```